**I have `match` figured out for my Idira SWA federation rule. What else belongs in the JSON?**

Six more fields appear in Anthropic's example Workload Identity Federation rule for Idira Secure Workload Access (SWA): a `name`, the federation issuer's ID, the Anthropic service account as `target`, the workspace ID, an OAuth scope and a token lifetime. Replace the `fdis_...`, `svac_...` and `wrkspc_...` placeholders with your own IDs. The values are the same in the Claude Console wizard and the Admin API.

```json
{
  "name": "swa-prod-my-service-account",
  "issuer_id": "fdis_...",
  "match": {
    "subject_prefix": "spiffe://prod.example.com/k8s-nodegroup/ns/my-namespace/sa/my-service-account",
    "audience": "https://api.anthropic.com"
  },
  "target": {
    "type": "service_account",
    "service_account_id": "svac_..."
  },
  "workspace_id": "wrkspc_...",
  "oauth_scope": "workspace:developer",
  "token_lifetime_seconds": 600
}
```